**I never marked the reasoning for caching, so I can leave it out of my budget, right?**

*My Claude agent returns thinking blocks with each tool result, and none of them carries a cache marker.*

No, budget for it. A thinking block can't be marked with `cache_control` (the field that sets a prompt caching breakpoint), but that doesn't keep it out of the cache. When you pass thinking blocks back on a later Claude API call along with tool results, they are cached as part of the request content, and this behavior occurs even without explicit markers. Thinking blocks read from the cache count as input tokens in your usage metrics, so include them both when calculating cost and when planning a token budget.